**A credit token is bound to the origin of its refusal**

Workspace, organization and platform all have to stay the same between a refused request and the retry that redeems its credit token. In the fallback credit beta on Claude Platform, changing any of them gets the retry rejected with a 400 `invalid_request_error`. A changed workspace produces `fallback_credit_token: does not belong to this workspace`. A changed organization produces `fallback_credit_token: does not belong to this organization`, which ends with `this account` on Amazon Bedrock and Claude Models on Google Cloud (Google managed). A changed platform produces `fallback_credit_token: was issued on a different platform`.